**`--add-dir`, `/add-dir` and `additionalDirectories` with network paths**

`--add-dir`, `/add-dir` and `additionalDirectories`, the flag, slash command and setting for adding directories in Claude Code, have refused network paths since version 2.1.257. The refused paths are UNC shares and `/net/<host>` automounts. Claude Code shows a message and declines before touching them. On Windows, the way to add such a location is a mapped drive letter.